**Surely an instruction appended mid-chat is weaker than one in the real system prompt? I'd rather rewrite `system` so the model takes it seriously.**

Rewriting gains you nothing and costs reasoning. On the Claude API, a `role: "system"` message placed mid-conversation has system-prompt authority, so a change delivered that way is as strong as a re-rendered prompt.

The two differ under preserved thinking, the check on models such as Claude Fable 5.2 that ties each `thinking` block to the conversation preceding it. Editing `system` invalidates the earlier blocks. An appended system message invalidates nothing, and it becomes part of the record that later blocks are checked against, so keep replaying it.

```json
{"role": "system", "content": "From now on, reply in French."}
```

Append it after a user message and leave `system` as it was.